Real tasks contain the real shorthand people use at work, which makes a person's own todo list the place to learn their workplace language. On that reasoning, Claude asks during first-run setup where the todos live. The answer might be an app (Asana, Linear, Jira, Notion and Todoist are the examples given), a notes file, or a local file like todo.txt or TASKS.md. This question opens the memory bootstrap in the `start` skill of Anthropic's productivity plugin.